**Our trial includes EKGs, and we haven't decided between central and local reading. What does the protocol template in the anthropics/healthcare clinical-trial-protocol skill ask us to write?**

Either way, Section 8.2 (Safety and Other Assessments) asks you to specify whether the electrocardiogram (EKG) is for screening purposes only. It also wants any specific collection and interpretation instructions, such as time points relative to dosing with the study intervention or other evaluations. With analysis at a central laboratory, the protocol summarizes instructions for collecting (for example, equipment), transmitting and archiving the EKG data, and the study's MOP outlines them further. With local reading, the protocol states how the EKGs will be handled, in what format (for example, digital or paper), and the instructions for local review.